**Create a Vault on Claude Platform on AWS**

On Claude Platform on AWS, Create a Vault lives at `https://aws-external-anthropic.$AWS_REGION.api.aws/v1/vaults`. It creates a vault, the Managed Agents beta resource that stores credentials for agents during sessions. The curl request is signed with `--aws-sigv4` and `--user`, and it sends the session token and the workspace ID as headers.

```bash
curl https://aws-external-anthropic.$AWS_REGION.api.aws/v1/vaults \
    -H 'Content-Type: application/json' \
    -H 'anthropic-version: 2026-10-21' \
    -H 'anthropic-beta: managed-agents-2026-04-01' \
    --aws-sigv4 "aws:amz:$AWS_REGION:aws-external-anthropic" \
    --user "$AWS_ACCESS_KEY_ID:$AWS_SECRET_ACCESS_KEY" \
    -H "x-amz-security-token: $AWS_SESSION_TOKEN" \
    -H "anthropic-workspace-id: $ANTHROPIC_AWS_WORKSPACE_ID" \
    -d '{
          "display_name": "Example vault",
          "metadata": {
            "environment": "production"
          }
        }'
```